**File links and the Browser pane in Claude Desktop**

The Browser pane in Claude Desktop's Code tab opens certain files that Claude links to in its replies, and which files depends on the session type. In a local session, clicking a link to an HTML, PDF, or video file opens that file in the pane. For SSH and WSL sessions, a click on a link to an HTML file shows a preview of the file in the pane.